**What would a realistic output schema look like for an agent that reviews customer accounts? I'm using the Claude Agent SDK in Python.**

Anthropic's agent-sdk-workshop gives one for its account-intelligence agent. It's a dataclass used as the schema for structured outputs, the feature where the model returns JSON validated against your schema:

```python
from dataclasses import dataclass, field

@dataclass
class AccountBriefing:
    account_id: str
    health: str              # "healthy" | "at-risk" | "upsell-opportunity"
    confidence: str          # "high" | "medium" | "low"
    positive_signals: list[str] = field(default_factory=list)
    risk_signals: list[str] = field(default_factory=list)
    recommended_play: str = ""
```

`account_id`, `health` and `confidence` are strings with no default, and comments list the intended values for the last two. Both signal fields are lists of strings that default to empty, and `recommended_play` defaults to an empty string.